**What comes back after a successful create**

Wei is building an inventory database of every Workspace his university lab creates, and he needs to know which columns to add and where the new identifier comes from.

A successful call to the Claude API's Create Workspace endpoint, `POST /v1/organizations/workspaces`, returns status 200 and an object whose `type` is always `"workspace"`. Its `id` looks like `wrkspc_01AbCdEfGhJkLmNpQrStUvWx`. The remaining fields are `archived_at`, `compartment_id`, `created_at`, `data_residency`, `display_color`, `external_key_id`, `name`, `tags` and `user_profile_id`.

Wei stores `id` as the primary key. `created_at` is an RFC 3339 datetime string, and `archived_at` is one too, or `null` if the Workspace is not archived. He makes `external_key_id` and `user_profile_id` nullable columns as well. `compartment_id` identifies the Workspace's encryption compartment.